Leaving Claude's beta new look for the previous layout keeps chats and pins in place, but some plans hide sections, the user-made sidebar groups, until the new look is on again. The change takes three clicks in Claude on the web or Claude Desktop on a computer. First comes your initials or name at the lower left, second "Back to the old look," and third "Switch back."